**Why the charter file alone is not a complete MCP submission**

Adding only the `.mdx` charter leaves the submission for a Model Context Protocol (MCP) group unfinished. The group also needs a line in the "Current groups" list, and its charter needs an entry in the navigation. All three additions belong in the same pull request to `modelcontextprotocol/modelcontextprotocol`. The navigation entry is placed under either Working Groups or Interest Groups, and the file that receives it is:

```
docs/docs.json
```